The phrase `the database has not applied`, found in the startup log, asks you to rerun the migration on a self-hosted Claude Managed Agents server so that risk detection has its database tables. How you do it depends on the deployment. Applying the change on Kubernetes runs the migration. Docker Compose takes two commands, in this order:

```
docker compose up -d
docker compose restart cma-server
```

Run the first only in a terminal with no `ANTHROPIC_`, `CMA_`, `SSL_CERT_`, or proxy variables set, using the stack's original `COMPOSE_FILE` value or `-f` options. Any other deployment runs `cma-server migrate` and restarts the servers.